On successor liability, `diligence-issue-extraction` (a skill in Anthropic's claude-for-legal corporate-legal plugin) gives Claude five things to flag. They are pending or threatened tort and products-liability claims; environmental matters and cleanup obligations; bulk-sale or fraudulent-transfer exposure, which asks whether the seller is retaining enough assets to pay its remaining creditors; the seller's post-closing dissolution plan, because plaintiffs chase the buyer if the seller dissolves; and whether the purchase agreement has an assumed/excluded-liabilities schedule that actually covers the known exposures.